**Building a fresh custom tool for Claude Managed Agents that tags tickets. It's reversible and nobody needs to sign off. Leave the policy alone?**

For a new custom tool, the recommendation is `auto` instead of the default `always_allow`, on one condition: your client checks `evaluated_permission` on each `agent.custom_tool_use` event before it runs the call. Reserve `always_ask` for calls that need a person's approval, can't be undone, or shouldn't run on relayed end-user text alone. Since `auto` relies on the tool's name and description, state what the tool changes:

```json
{
  "type": "custom",
  "name": "tag_ticket",
  "description": "Adds a tag to a support ticket, modifying the ticket record.",
  "input_schema": {
    "type": "object",
    "properties": {
      "ticket_id": { "type": "string" },
      "tag": { "type": "string" }
    },
    "required": ["ticket_id", "tag"]
  },
  "permission_policy": { "type": "auto" }
}
```